An infusion center nurse manager reviews the code list that Claude produced for a patient's visit. She scans for entries beginning with J or Q, finds none, and asks whether something went wrong.

Nothing did. The procedure-coding skill in Anthropic's anthropics/healthcare repository tells Claude in its output step: "Do not output J#### or Q#### codes." The notation means the letter J or Q followed by four digits, and such codes stay off the final list of claim codes.

Other parts of the infusion visit are still in scope. The skill has Claude code the administration of an injection, infusion, or IV push, plus an add-on for each additional sequential push or hour. It also has Claude look for certain injectable drugs given during a hospital outpatient encounter that carry their own pass-through C-code, matched by drug name. Neither J#### nor Q#### codes appear in the result.